**Ran `pip install -U anthropic` on our build box expecting 1.x, and `anthropic.__version__` still shows a 0.x release. Is pip broken?**

Check the interpreter first. Version 1.x of the `anthropic` Python SDK requires Python 3.10 or newer, and on Python 3.9 `pip` keeps resolving the last 0.x release. If the box runs 3.9, pip is behaving correctly.

Your code continues to run against 0.x in that state, and nothing breaks until the project moves to Python 3.10+. Once the machine is on 3.10 or later, upgrade again and confirm what was installed:

```bash
python -c "import anthropic; print(anthropic.__version__)"
```